A user who asks "how many candidates" or requests a "hiring status" is using wording that one skill in Anthropic's HR plugin lists as a trigger. The phrases "recruiting update" and "candidate pipeline" appear on the same list. The exact words are not the only route: discussion of sourcing, screening, interviewing or extending offers is also named as a trigger. All of these conditions belong to `recruiting-pipeline`, a skill in the human-resources plugin of the anthropics/knowledge-work-plugins GitHub repository.